**Q: I'm on the finance side and we have existing commitments to draw down. My understanding is that Claude Platform on AWS usage lands on our AWS bill and counts toward them. Have I got that right?**

Yes. Billing for the Claude Platform on AWS goes through a single AWS invoice, and Anthropic says that invoice fully retires against a customer's existing commitments. Anthropic calls this commitment retirement and listed it, with AWS authentication and billing, when it announced general availability on May 11, 2026. One caution applies to customers with an existing Bedrock private offer: Anthropic asks them to contact their Anthropic or AWS account executive first, because discounts cannot be applied retroactively to usage incurred before a Claude Platform private offer is accepted.